A sergeant reviews an email that one of her detectives has drafted to Anthropic, seeking records about a Claude account in an official investigation. It is signed "Investigations Unit" and names no person and no phone line.

Anthropic asks for three contact details in a law enforcement request. The first is the name of the contact person handling the matter, such as a detective or investigator. The second is that person's phone number. The third is the official law enforcement agency request email address. The sergeant sends the draft back so the detective can add his name, his number and the agency's official address for requests. Anthropic's email route is meant for agents authorized to gather evidence in connection with an official investigation, and Anthropic PBC discloses account records solely in accordance with its Terms of Service and applicable law.